The AWS Continuum plugin, according to its listing on the Claude marketplace, lets users see which security risks are real. The listing also says users can drive each of those risks to a tested fix. Both claims come from the plugin's own description, which presents AWS Continuum as a tool for handling security risks from within a coding agent.